A first-year teacher sees that the toughest part of his history standard is beyond several struggling students, and his instinct is to cut that part from their version of the lesson.

The social studies reference in Anthropic's `k12-lesson-differentiation` skill rules that out under R2, standard scope preservation. The rule reads: "Every level addresses the original standard. Every standard element stays in play across all levels — including the hard cases." Its reasoning is that the standard's hardest cognitive demand is exactly what below-level students most need to encounter with scaffolds, and it is not the element to drop. When Claude builds tiers under this skill, it is told to keep the difficult element in the below-level version and add support around it.